# Choosing a GitLab access token for claude.ai organization plugin sync

Organization sync distributes an organization's own plugins on claude.ai from a marketplace, the repository that lists them. For a marketplace on gitlab.com or a self-managed GitLab instance, sync reads the project with an access token. The token is stored in a GitLab configuration, which an Owner adds for that host at **Organization settings > Git providers**. These configurations are in public beta and apply only to plugin marketplace sync. Create the token in GitLab first, because the configuration holds it.

**Which kind of token?** Personal, group, and project access tokens all work. The test is reach: the token must be able to read the marketplace project and any plugin source projects on the same host.

**Which permissions?** That depends on whether Claude should also create the webhook for automatic sync.

| Goal | Legacy token | Fine-grained token | Role |
| --- | --- | --- | --- |
| Sync the marketplace | `read_api` scope | **Project: Read**, **Branch: Read**, **Repository: Read** | At least Reporter |
| Also create the webhook | `api` scope | The three above plus **Webhook: Create and Delete** | Maintainer |

**How to decide:**

* Choose the first row if you only want Claude to read the marketplace. Automatic sync is still available with such a token, and it starts once the marketplace's webhook has been added in GitLab.
* Choose the second row if you want Claude to create the webhook and the token can have the Maintainer role.

The role requirement is the same for legacy and fine-grained tokens within each row.